**A conversation about the second agent in a roster**

Two engineers are looking at a market-research agent built on Claude Managed Agents (beta). It is a coordinator on `claude-opus-5-6` whose roster, the list of agents it can delegate to, holds only `{"type": "self"}`.

**Priya:** Delegation works. The copies each read a stack of vendor pages and report back. What comes next?

**Tomás:** Look at what the copies spend their tokens on. They search, read and extract. That is a lot of input tokens and very little hard reasoning, so it fits a cheaper model than the coordinator's.

**Priya:** So I change the coordinator's model?

**Tomás:** No, you create a separate worker agent on a smaller current-generation model and list it beside `self`. Claude Haiku 5.5 is the first choice. Pick Claude Sonnet 5.6 when the worker needs more judgment.

**Priya:** Can I paste in the coordinator's prompt and tools?

**Tomás:** Keep the worker narrow: one focused `system` prompt, and just the tools the job needs. In the Python SDK it could look like this.

```python
worker = client.beta.agents.create(
    name="Web researcher",
    description="Low-cost, read-only researcher. Give it one well-scoped question.",
    model="claude-haiku-5-5",
    system="Answer exactly the question you are given. Report concise findings with a source URL or file path for every claim.",
    tools=[{
        "type": "agent_toolset_20260401",
        "default_config": {"enabled": False, "permission_policy": {"type": "auto"}},
        "configs": [{"name": n, "enabled": True} for n in ("read", "glob", "grep", "web_fetch", "web_search")],
    }],
)
# in the coordinator's subagents object:
# "predefined_agents": [worker.id, {"type": "self"}]
```

**Priya:** What is left for the large model?

**Tomás:** It plans the work, checks what comes back and writes the synthesis. The bulk reading goes to the worker.